Putting a resource, video or bonus page behind an email signup requires choosing what everyone can see and what opens after submission. That planning, along with setting up the email capture popups and content lockers themselves, is the work of content-gate-popups. It is one of the 16 skills in Email List Growth - Automations.app, a plugin listed in the Claude marketplace.